**We're about to enable the IP allowlist for our Claude organization. I've got our production servers written down. Is that enough?**

Only if nothing else connects. The IP allowlist, a beta feature, denies covered requests from any address that isn't listed, so take an inventory of all the networks that your servers, CI and users connect from before enabling it. Go through data centers, CI systems, offices, VPNs and proxies, plus the workers of any self-hosted sandboxes you run. Record the public IPv4 and IPv6 addresses for each. Include the network you are on while you configure the list.

Be careful with home and mobile connections, since those addresses often change with no warning.